Claude apps gateway is Anthropic's own self-hosted gateway for Claude Code, and it is included in the `claude` binary. As a gateway, it is a proxy that the organization runs between Claude Code and a model provider. Its upstream, the provider it routes requests to, can be Amazon Bedrock, Claude Platform on AWS, Google Cloud, Microsoft Foundry or the Anthropic API.